# Questions about registration, tokens and scopes over an MCP tunnel

These answers concern **Tunnel OAuth configuration**, the Claude Enterprise connector setting that supplies OAuth URLs for an MCP server reached through an MCP tunnel. It works with dynamic client registration or with your own OAuth client.

**When is "Registration endpoint (optional)" really optional?**
The client type decides. Dynamic client registration requires the field, and your own OAuth client requires it to be blank. When filled, it resembles **Token endpoint**: an `https://` URL on the tunnel hostname of the authorization server's route, such as `https://auth.abc123.tunnel.anthropic.com/oauth/register` next to `https://auth.abc123.tunnel.anthropic.com/oauth/token`.

**Our token endpoint is public. Can we skip the tunnel hostname?**
Yes, if Claude can reach the `https://` URL and it shares its origin (scheme, host and port) with **Authorization endpoint**. The same holds for the registration field.

**Why not any public host?**
Claude sends the token exchange and the client credentials to these URLs, so the fields take only that origin or addresses under `tunnel.anthropic.com`.

**How are scopes written?**
**Requested scopes** lists what Claude asks for at sign-in, with spaces between entries: `openid docs:read docs:write offline_access`. Add `offline_access` when the authorization server's metadata lists it, so that members stay connected.

**Which scopes does dynamic client registration register?**
Claude takes those named in the MCP server's `401` response. When the response names none, Claude falls back to `scopes_supported` in the server's protected-resource document.

**What if we need a scope outside that set?**
Every requested scope has to be among the registered ones. If one isn't, use your own OAuth client.